Reading her group's founding document, Noor, a regular contributor to a Model Context Protocol (MCP) group, notices that its description no longer matches the work being done. Everyone on the last call agreed, and she is ready to edit the file herself.

That document is the group's charter, and SEP-2149, the MCP Group Governance and Charter Template (Final, created 2025-01-15), controls how it changes. An amendment needs two things: a proposal from a Lead or Facilitator (the group's operational leadership) or from a Core Maintainer, and approval by Core Maintainers. The rule is identical for Working Groups and Interest Groups. Agreement on a call does not meet it, so Noor should ask her Lead or Facilitator to propose the change for Core Maintainer approval. As a Final SEP it is a historical record, and later process changes are not reflected.